**Rejected or missing repository credentials**

A Claude Managed Agents session (beta, Claude API) continues to run when a repository host turns down its credentials or demands credentials that were never supplied. The session simply goes on without that repository. For this reason the `retry_status` field, which tells the client what to do next, is `retrying` every time for this error and never `exhausted` or `terminal`. The `session.error` event that records the problem has the error type `repository_authentication_error`.